**`user.define_outcome`: the default start for one-deliverable jobs**

`user.define_outcome` is a kickoff event in Claude Managed Agents, Anthropic's hosted agent service, where each run is called a session. The event carries a rubric: explicit criteria that can each be graded independently. Once the session has it, the harness that runs the agent iterates on the work and grades it until the rubric passes. This is the default kickoff when the job yields one checkable deliverable, such as a report, a dataset or a pull request. A session kicked off this way should not receive a `user.message` kickoff as well.